Priya runs a small online tea shop and handles its email marketing herself. She would like to ask how her newsletters are doing, learn more about who is on her lists, and get a first version of the next mailing, all by typing ordinary questions instead of clicking through report screens.

Her email tool is Campaign Monitor, a marketing platform for creating, sending and measuring campaigns. Campaign Monitor is listed as a plugin in the Claude marketplace, with the tagline "Report, audit, and draft campaigns in plain language." After she adds it to Claude and connects her account, three kinds of work become available in plain language: checking campaign performance, understanding her audience, and drafting her next campaign. The listing's "Add to Claude" button is where she starts.